**Q: How does the law-student plugin's exam-forecast skill show which topics matter most?**

It uses a table titled "Subject weighting (historical)". The forecast template for this skill, in Anthropic's claude-for-legal repository, lays it out like this:

```markdown
| Topic | Past exam weight (avg) | In current syllabus? | Forecast weight |
|---|---|---|---|
| [topic 1] | [%] | [yes/partial/no] | [heavier / stable / lighter] |
```

Each row covers one topic. The second column gives the topic's average weight on the past exams as a percentage. The third records whether the topic is in the current syllabus, answered as yes, partial or no. The last column gives the forecast weight for the upcoming exam, which is heavier, stable or lighter.